A veterinary clinic's scheduling app, written in PHP, uses Claude to word appointment reminders. To make debugging easier, its developer wants every outgoing request stamped with a random identifier, and wants that logic in a named class.

The Anthropic PHP SDK supports class-based middleware, which is code that runs around each HTTP request the client sends. The class implements `Anthropic\Middleware`. Its `handle()` method receives the request and the `$next` closure, and returns a response:

```php
use Anthropic\Middleware;
use Psr\Http\Message\RequestInterface;
use Psr\Http\Message\ResponseInterface;

final class TracingMiddleware implements Middleware
{
    public function handle(RequestInterface $request, \Closure $next): ResponseInterface
    {
        return $next($request->withHeader('x-trace-id', bin2hex(random_bytes(8))));
    }
}

$client = new Client(requestOptions: ['middleware' => [new TracingMiddleware()]]);
```

`handle()` adds an `x-trace-id` header and hands the modified request to `$next`. Registration happens in the last line, where an instance goes into the client's `middleware` array.